**A Page-by-Page Walk Through the Back of an Initiation Report**

The initiating-coverage skill in Anthropic's anthropics/financial-services repository (equity-research plugin) lays out its final Word report by page range. This walk follows the later ranges as the Task 5 reference defines them.

**Pages 18-30, Financial Analysis.** Among the sections in this range is Growth Drivers, at 800-1,200 words. It treats 3-5 key drivers. Each one is quantified with a specific opportunity size, given a timeline and milestones, and backed by supporting data from the model.

**Pages 31-40, Valuation Analysis.** Valuation Methodology is set at 800-1,200 words. DCF Analysis and Comparable Companies are each allotted 300-400 words. Precedent Transactions gets 200-300 words and is written only if applicable. Valuation Reconciliation also gets 200-300 words.

Price Target & Recommendation closes the range at 300-500 words. It states one final rating from BUY, OUTPERFORM, HOLD, UNDERPERFORM or SELL. The price target is shown with its upside from the current price, and the time horizon is 12 months. The section also names 3-5 key catalysts with specific timeframes and 3-5 key risks to the target, each with its impact quantified.

**Pages 41-50, Appendices.** Three groups of material end the report:

- Data sources and references, every source dated and sorted into SEC filings (with EDGAR links), earnings calls (with transcript links), company materials, industry reports and news articles. All URLs must be clickable hyperlinks.
- Detailed financial model assumptions, including calculation methodologies and the data sources for historical figures.
- Additional supporting tables, namely extended financial projections, detailed comparable companies data and sensitivity analyses.